The cost of progress updates doesn't depend on display. Each update, a short note that a supported model such as Claude Fable 5.2 writes between tool calls on the Messages API, counts as output tokens at its full length. That charge applies when the app shows the note through the beta setting `thinking.display` with the value `"updates"`, and it applies equally when the app never puts the note on screen.